A natural history museum has one developer and three groups of users: curators who chat on claude.ai, a kiosk backend that calls the Claude API, and the developer herself in Claude Code. She wants one folder of label-writing instructions and scripts to serve all three.

Agent Skills fit: a Skill packages instructions, metadata and optional scripts that Claude uses automatically when relevant. Its runtime, however, depends on the product surface. On claude.ai, network access is full, partial or absent, depending on user or admin settings. On the Claude API there is no network access and no package installation during execution. Claude Code gives full network access but discourages global installs, so packages go in locally.

She plans the Skill for each target's constraints, which for the kiosk means working offline with pre-installed packages. Custom Skills do not sync across surfaces, so she also manages each copy separately.